**Cheap reading no matter how the lead delegates**

A rostered worker's tokens are billed at its own model's rates, so the saving from a small model depends on reading work actually reaching it. A coordinator in Claude Managed Agents (beta) has two ways to hand work off: subagent threads and workflow runs. The research setup with a `claude-opus-5-6` lead and a `claude-haiku-5-5` worker covers both. The worker's ID (`worker.id` in the Python SDK) is placed in `predefined_agents` under `subagents` and again under `workflows`, and each of those blocks carries `"inline_agents": {"type": "disabled"}`.